**Q: I left Claude Code working in the desktop app while I went to lunch, with background tasks kicking off turn after turn. When I got back there were fewer prompt suggestions than usual. Is something wrong?**

Nothing is wrong. Claude Code 2.1.349 (December 16, 2026) changed prompt suggestions to appear less often after 8 turns in a row that were started by background tasks. The stated purpose was to save usage until you're back. The change applied in three places: cloud sessions, the desktop app and VS Code. Suggestions were made less frequent, not removed, and the trigger was that run of 8 consecutive turns started by background tasks.